**Worked example: a sandboxed agent billed to each customer**

Example Analytics for Claude runs an agent in a sandbox for every customer. It uses Linked billing, the Claude API beta that lets customers pay for Claude usage through their own Claude organization. The team doesn't fully control the code in the sandbox.

**Choosing the credential.** Code of that kind is a case for billing with the customer's own access token. Each customer's connection supplies one, and it can bill that customer alone. Had the back end billed only with the credential of the operator service account, the non-human account that bills linked customers, **Offline access** would have stayed off.

**Handling expiry.** An access token expires within 1 hour. To get new ones without returning to the customer, the team needs refresh tokens. An admin opens the app's **Permissions** tab in the Claude Console and turns on **Offline access**, which makes the `offline_access` scope available to request. Each customer is then sent to approve with these scopes:

```
billing:attribution offline_access
```

**Verifying the setup.** The app's page shows no warning that the app can't authenticate. **Client authentication** lists the identity provider, its **Expected audience**, the operator service account and the default workspace. **Permissions** shows `billing:attribution` on under **Billing**, and **Offline access** on as well, since the team chose refresh tokens.

**Protecting the tokens.** Requests made with customers' tokens run in the app's default workspace. After the first customer links, the team keeps that workspace unarchived, because archiving it would revoke every OAuth token that runs there and cannot be reversed.